**"Extra inputs are not permitted" on a correctly spelled thinking field**

A request sets `thinking.block_binding.prefix_mismatch_behavior` with no typo in it, yet the Claude API returns a 400 that finishes with `block_binding: Extra inputs are not permitted`. The body isn't at fault; a header is missing. The field, which governs thinking blocks after a history edit, exists only under a beta that the request has to name. The Claude API, Claude Platform on AWS, Bedrock and Vertex all offer that beta, while Foundry support hasn't been confirmed. The header to add is:

```
anthropic-beta: thinking-binding-controls-2026-08-01
```